In Anthropic's Engineering plugin, the `documentation` skill assigns four parts to a README. The first explains what the project is and why it exists. Next comes a quick start, which should take less than 5 minutes to first success. Configuration and usage follow, and the list ends with a contributing guide.